# Code Review: A Python Handler for the Claude Memory Tool

The memory tool of the Claude API (`{"type": "memory_20250818", "name": "memory"}`, stable, no beta header) lets Claude request operations on files under `/memories`, and the application runs them. This review covers two application-side Python functions. Each receives the path Claude sent and `local`, the `pathlib.Path` that the application mapped it to.

```python
import shutil

def handle_delete(path, local):
    if local.is_dir():
        shutil.rmtree(local)
    else:
        local.unlink()
    return f"Successfully deleted {path}"

def read_lines_for_edit(path, local):
    # shared by str_replace and insert
    return local.read_text().splitlines()
```

**Approved: recursive removal.** The `delete` command takes a `path` to a file or a directory, and a directory goes together with all its contents. `shutil.rmtree` matches that behavior, and the return value is the recommended success string.

**Blocking: the root is unprotected.** A `delete` of `/memories` would erase the whole store. The tool description tells Claude that it cannot delete or rename that directory, so the handler should refuse the call. The `rename` function needs the same check for an `old_path` equal to the memory root.

**Blocking: directories reach the edit helper.** `str_replace` and `insert` operate on files only, yet `read_lines_for_edit` tries to read whatever it is given. When the path is a directory, both commands should return a "file does not exist" error, sent in a `tool_result` block with `is_error` set to `true`.

**Blocking: neither function shows path validation.** Because this application performs every file operation Claude requests, security safeguards are the developer's job. A path such as `/memories/../../secrets.env` can escape the memory directory, so every path in every command must be validated. `pathlib.Path.resolve()` and `relative_to()` can confirm that the canonical path stays inside the memory directory.